A data engineer, Amara, wants her agent to run shell commands in a scratch directory but to be refused when it issues `rm`. Her colleague's documentation agent shouldn't have a shell at all.

The `disallowedTools` option of `query()` in the TypeScript Agent SDK (`string[]`, default `[]`) serves both, depending on how the entry is written. A bare name such as `"Bash"` removes the tool from Claude's context, which suits the colleague. A scoped rule such as `"Bash(rm *)"` leaves the tool available and denies matching calls, which suits Amara:

```typescript
import { query } from "@anthropic-ai/claude-agent-sdk";

for await (const message of query({
  prompt: "Inspect the export files",
  options: { disallowedTools: ["Bash(rm *)"] },
})) {
  console.log(message);
}
```

The scoped denial holds in every permission mode, including `bypassPermissions`. It applies to the command as written.